**`/usage-credits` in Claude Code**

`/usage-credits` is the slash command that Claude Code called `/extra-usage` before version 2.1.144. That release renamed the term "extra usage" to "usage credits" across the text of the CLI (command-line interface), and the command took the matching new name. The old command name was not removed and still works.

```
/usage-credits
```